The example serious adverse event (SAE) definition in the NIH/FDA clinical protocol template of Anthropic's clinical-trial-protocol skill is taken from the drug regulations, 21 CFR 312.32(a). It treats an adverse event or suspected adverse reaction as "serious" if, in the view of either the investigator or the sponsor, it results in any of these outcomes: death, a life-threatening adverse event, inpatient hospitalization or prolongation of existing hospitalization, a persistent or significant incapacity or substantial disruption of the ability to conduct normal life functions, or a congenital anomaly/birth defect.